**Q: A teammate says our chat box must be disabled whenever the session isn't idle, or the API will refuse the input. True for async tools?**

Your teammate is mistaken. In a Claude Managed Agents session with async tools (beta, header `managed-agents-2026-04-01`), the client can send a `user.message` event while tool calls are still open. There is no need to wait until the session goes idle. The API also accepts a `user.message` when the session is at `requires_action`.

The chat box can therefore stay enabled during long work. Keep your error handling in place, though, because the API still rejects a message in a few cases, and your client should be ready to handle a refusal when one happens.